An editor at a television archive watches an agent catalog hundreds of old broadcast transcripts. Its prompt still holds a rule written for an earlier model: "After every 3 tool calls, summarize progress." The team has since moved to Claude Sonnet 5 and wonders whether the rule earns its place.

Removing it is worth a try. Claude Sonnet 5 gives the user regular, higher-quality updates throughout long agentic traces, meaning extended runs of tool calls, so scaffolding that forces interim status messages may be unnecessary.

Should the updates then turn out too long, too short, or focused on the wrong things, the prompt should describe explicitly what they ought to look like and provide examples:

```text
Keep each progress update to one sentence naming the collection and the count so far.
Example: "1970s news bulletins: 40 transcripts cataloged."
```